**Where's the `session_id` filter on `files.list`? I only want the files for a single Claude Managed Agents session, using the Ruby SDK.**

The parameter is named `scope_id`, and its value is the session ID. Send it together with the `managed-agents-2026-04-01` beta in the `betas` array:

```ruby
files = client.beta.files.list(
  scope_id: "sesn_abc123",
  betas: ["managed-agents-2026-04-01"]
)

files.data.each { |f| puts f.id }
```

Replace `"sesn_abc123"` with your own session's ID, or pass `session.id` if the session object is at hand. The method is on `client.beta.files`, the same place as upload and download, and the matching files are in `files.data`. Each entry's `id` is what `client.beta.files.download` needs when you want to fetch that file's contents.